`client.beta.messages.create` sends each request in Anthropic's example of a manual loop over the beta browser toolset. The call goes through the beta Messages API. In Python, with `client` as the Anthropic client and `browser` as the driver instance, it looks like this:

```python
messages = [{"role": "user", "content": "Open example.com"}]
response = client.beta.messages.create(
    model="claude-opus-5-6",
    max_tokens=1024,
    tools=[browser],
    messages=messages,
)
```

The conversation starts from the single user message "Open example.com", and the loop repeats the request with a longer `messages` list on each turn.